**Q: I'm new to this and have a pile of case documents, many describing the same events. Can the Litigation Legal plugin for Claude turn them into a timeline?**

Yes, the `chronology` tool in the Litigation Legal plugin is made for that. A chronology is a timeline of dated events, and the tool can build a new one or update one that already exists. It works from declared document sources and from uploads. The plugin's Claude marketplace listing names three things that happen to the material: dated events are extracted, they are de-duplicated, and they are tagged by significance. De-duplication addresses your repeated events. The significance tags follow the matter theory, so an event's importance is judged against the theory of that particular matter.